Picture a recognized Compliance Access Key whose sole scope is `read:compliance_user_data`, used to fetch Security posture results from the Compliance API. The call is refused, and the fix is a key with `read:compliance_org_data` or `read:org_audit`; lacking both is the usual reason for a 403 `permission_error`. Now picture a request with no key, an unrecognized one, or one that is not a Compliance Access Key or Admin API key. Putting a valid Compliance Access Key in the `x-api-key` header resolves that case, which the endpoint reports as 401 `authentication_error`.